**Q: I want to hide the passcode and invite link in our embedded Zoom web meeting and drop a few built-in buttons. I assume overriding Zoom's CSS is the normal way to do it?**

No, CSS overrides are the last resort. For hiding the passcode or invite URL, or removing built-in controls, the Meeting SDK troubleshooting guide in the partner-built Zoom plugin for Claude gives three pieces of advice. Confirm whether you are using Client View or Component View, the two web views that it distinguishes. Prefer supported customization options, such as `customize.meetingInfo` in Component View. Avoid brittle CSS hacks unless there is no supported alternative. For more detail, the guide points to `web/references/component-view-ui-customization.md`.